The concentrated-positions flag in the portfolio-rebalance-review drift-analysis template of Anthropic's Claude for Financial Advisors plugin is labelled "Concentrated positions (above this review's 10%-of-household flag)". For each position over that threshold, it lists the position, its percentage and where it is held. It then states whether the position is within or outside the reference the household is measured against, or reads "no stated reference on file". If no position qualifies, the entry is "none".